`membership_admin` and `owner` are administrative roles in a Claude Enterprise organization, and neither blocks the beta Admin API request `POST /v1/organizations/users/{user_id}/sign_out`. A key with the `write:members` scope can sign out people in those roles, along with members whose custom roles include the permission to manage owners. The primary owner is the exception. In claude.ai, owners and the primary owner can sign out the same people with **Sign out everywhere** on the Members page.